Changes to an existing OIDC federation issuer appear in the Claude API's compliance activities feed with before and after values. A changed field is reported as `name`, `issuer_url`, `discovery_base`, `jwks_source`, `jwks_url`, `jwks_keys_sha256`, `jwks_polling_disabled_at`, `ca_cert_pem_sha256`, `check_jti`, `max_jwt_lifetime_seconds` or `unspecified`. That label is the `type` of an entry in the optional `updates` array, next to `previous_value` and `current_value`. The record points to the issuer through `federation_issuer_id`, and `GET /v1/compliance/activities` returns it under the activity type `platform_federation_issuer_updated`.